After his team reorganized its security groups, a site reliability engineer named Olu watches Claude apps gateway on AWS exit during boot with a Postgres connection-timeout error. The gateway keeps session state in an Amazon RDS for PostgreSQL instance, which in the AWS example sits in private subnets and isn't publicly accessible.

A timeout at boot has two causes to check. The database's security group may not admit the gateway's security group on port 5432. Or the gateway service may be running outside the VPC that holds the database.

Olu adds a rule on the database's security group that allows 5432 from the gateway's security group. He also confirms that the service runs in the same VPC as the DB subnet group, and moves it there if it doesn't.